The university computing cluster where a postdoc in microbiology works does not offer Docker, and the instructions she copied from a labmate's laptop assume it is there.

The nextflow-development skill in Anthropic's bio-research plugin (knowledge-work-plugins repository) covers this in its troubleshooting reference. On HPC (high-performance computing) systems without Docker, it says to run nf-core pipelines with Singularity instead, selected through the `-profile` option:

```bash
nextflow run nf-core/<pipeline> -profile singularity ...
```

If Singularity then runs into cache issues, the reference fixes them in two commands. The first sets the environment variable `NXF_SINGULARITY_CACHEDIR` to a folder under her home directory, and the second creates that folder:

```bash
export NXF_SINGULARITY_CACHEDIR="$HOME/.singularity/cache"
mkdir -p $NXF_SINGULARITY_CACHEDIR
```

Basic setup of Docker, Nextflow and Java is handled elsewhere, in Step 1 of the skill's SKILL.md file.